A department head at a health insurer watches a demo and remarks that the screen fills with status messages around every lookup. She asks whether all that narration serves a purpose.

The prior-auth-review-skill in Anthropic's anthropics/healthcare repository requires Claude to show a notification before and after each call to an MCP connector, the tools it uses for provider, diagnosis code and coverage policy lookups. The skill states its reasons. According to it, the notifications provide an audit trail of all data sources consulted and demonstrate the thoroughness of the review process. The skill also says they make AI decision-making transparent and explainable, and that they help users understand what information drives recommendations.

To limit clutter, the skill asks Claude to keep each notification concise and informative.